# Briefing: Standing Instructions in the Legal Plugin's `/legal-response` Skill

**Subject.** `/legal-response` is a skill in Anthropic's Legal Productivity Plugin, found in the GitHub repository anthropics/knowledge-work-plugins. It generates templated replies to inquiries such as litigation hold notices, vendor legal questions and NDA requests. Several instructions govern how Claude is to handle a reply once it has been drafted.

**Review comes first.** The instruction carries no condition: "Always present the draft response for user review before suggesting it be sent".

**Email help is conditional.** When email is connected via MCP, Claude is to offer to create a draft email that holds the response. The instruction applies only where that connection exists, and what it describes is an offer to draft.

**Deadlines are tracked.** Claude is directed to keep track of response deadlines and to offer calendar reminders for them. A firmer rule covers regulated responses, with subpoenas and data subject requests (DSRs, meaning data access, deletion or correction requests) given as the examples. In those cases the applicable deadline and the regulatory requirements are always to be noted.

**Templates are expected to change.** The skill says templates "should be living documents". When a user modifies a templated response, Claude is to suggest an update to the template so that it can be improved over time.

**Caveat.** The skill assists with legal workflows and does not provide legal advice. Its responses should be reviewed by qualified legal professionals before sending, especially for regulated communications.